The office manager of an architecture studio wants a script to open a new project page in Notion for every signed contract. She pictures each one at the very top level, not tucked under anything else.

The API does not allow that placement. In the Notion API reference of the notion-api skill in Anthropic's claude-tag-plugins repository, a top-level object has this `parent`, the field that names an object's container:

```json
{"type": "workspace", "workspace": true}
```

That parent type is read-only. Her script may see it when reading a top-level object, but it cannot create anything at the workspace level via the API. `POST /pages` takes a `data_source_id` parent for a database row or a `page_id` parent for a sub-page. She can instead have the script create each project as a sub-page of an existing page by passing that page's ID as `page_id`.